**My support agent on Claude Opus 5.6 looks up an order, then picks a follow-up tool based on the order's status. Thinking blocks appear mid-loop. Bug?**

No bug. Reasoning that turns up partway through a loop of tool calls is interleaved thinking, the part of adaptive thinking that lets Claude think after a tool returns and before it acts again. In the Messages API it's on by default, and in Managed Agents it's always on.

Your design is one of the cases the feature affects: the next step depends on what a tool returned. Claude can read the order status, reason about it, and choose the follow-up from there. Keep those thinking blocks in place, and send each response back whole when you return the next tool result.